Two requests announcing the same idle session can reach your server from Claude Managed Agents (beta) webhooks, and they may be a single event delivered twice. To tell, compare the identifier at the top level of each payload, for example `whe_9d5c1f7e...`. It stays constant across delivery attempts, so a match means the later request is a retry that can be dropped. That field is `event.id`, and the `webhook-id` header carries an identical value.